Results for a CI-log explainer refuse to give a clean verdict. Lint errors and missing dependencies are diagnosed correctly however hard the model thinks, but six flaky-test investigations succeed only at the deeper setting. Paying for depth everywhere feels wasteful.

This is a mixed curve in a Claude API effort sweep: some tasks flipped outcome between `output_config.effort` settings. The developer lists those six by name, because they are the candidates for two targeted levers. One is re-running failures at higher effort, which needs a usable failure signal such as a checker or validator; the checker's cost and the doubled wall-clock time on failures count. The other is varying effort between user turns through the per-message form, which keeps the cached prefix where it is accepted. Something must then identify hard turns, either a known task type or a classifier whose cost and mistakes count. It is validated on the eval.